Copy a conversation generated under account A into a request sent by account B, and the outcome on Claude Haiku 5.5 turns on how the two are related. If B is linked to A, the reasoning in the conversation works. If B is unrelated, the call still completes, but the Claude API has already discarded the reasoning and the model never receives it. The pieces affected are thinking blocks, which on Claude Haiku 5.5 function only in their originating account or a linked one.